The `_elements` sheet is part of the spreadsheet produced by the `/claim-chart` skill in the litigation-legal plugin of Anthropic's claude-for-legal repository. It documents where the chart's elements came from: a pattern jury instruction (CACI, NYPJI or a federal circuit pattern charge, for example), a cited statute, a Restatement section, or a patent-claim parse. According to the skill, this sheet "is what makes the chart auditable," because a reader can see the origin of the elements.